# Claude for Work Accounts and Who Manages Them

Anthropic's products fall into two groups when the question is how data is handled. The commercial group includes Claude for Work and the Anthropic API. The consumer group includes Claude Free, Pro, Max and Ultra, along with Claude Code when it is used from an account on one of those plans. Anthropic describes data handling for the consumer products separately, so a statement about a Pro account should not be assumed to hold for a work account, or the reverse.

Claude for Work is the name for two organizational plans, Team and Enterprise. A Claude for Work account, also called a Work account, is an account tied to an organization's plan of either kind. A person who uses Claude through an employer's Team plan has one, and so does a person on an employer's Enterprise plan.

Control of a Work account rests with the organization. Each organization designates a Primary Owner, and this person manages every member's Work account together with all the data associated with it. The member uses the account, while the Primary Owner manages it.

Members are told about this arrangement at the start. When a Claude for Work plan account is set up, the member receives details about data access and control for that account.

**Review terms**

- *Claude for Work plan:* the Team plan or the Enterprise plan.
- *Primary Owner:* the person an organization designates to manage members' Work accounts and their data.
- *Consumer products:* Claude Free, Pro, Max and Ultra, and Claude Code used from accounts on those plans.